**Q: How do I start a review with the Code Review plugin from the Claude marketplace?**

Run its command on any PR (pull request) branch:

```
/code-review
```

That one command launches the full automated review. The Code Review plugin then analyzes your changes, scores the potential issues it finds, and posts actionable feedback directly to GitHub. Because the results are posted to GitHub, that is where you read the comments once the review has run.